**Asking for the camera or for external origins**

An interface shown in a chat by a web-based Model Context Protocol (MCP) host typically runs in a sandboxed iframe, an embedded frame with limited access to the surrounding page. Such an interface, known as an MCP App, may want more than the sandbox gives it. To request a capability like the microphone or camera, it includes `permissions` in the `_meta.ui` object of its UI resource, the resource containing its HTML. To control the external origins from which it can load resources, it includes `csp` in that same object.